**The advisor must still match after an update**

The advisor of a Claude Managed Agents (beta) agent is a second model that the agent consults. The API checks the combination that results from an agent update: the agent's model and the advisor's model have to form a valid pair, and otherwise the response is a 400 error. When the current advisor doesn't pair with the model you are moving to, include a new advisor model in that same update.